**`identity_providers`**

The `identity_providers` setting, returned by the Compliance API at GET `/v1/compliance/organizations/{organization_id}/settings`, lists the identity provider (IdP) connections of the parent organization, oldest first. Entries contain `id`, `directory_sync_enabled`, `sso_enabled`, `shown_at_sign_in` and `sso_restricted_to_scim_directory_members`. All organizations under the same parent report the same list, and it is returned only to API keys that are not restricted to a single organization.

One entry looks like this:

```json
{
  "id": "id",
  "directory_sync_enabled": true,
  "shown_at_sign_in": true,
  "sso_enabled": true,
  "sso_restricted_to_scim_directory_members": false
}
```